**Java code intelligence and refactoring in Claude Code**

Java developers who want code intelligence and refactoring in Claude Code get both from a language server, Eclipse JDT.LS. Anthropic provides that server for Claude Code through a plugin kept in its `claude-plugins-official` GitHub repository, under the `plugins` folder that is set aside for Anthropic's own plugins. The name of this plugin is jdtls-lsp.